**Q: I ran the same batch twice with a cached system prompt and the second bill was about three times the first. Did I break my caching?**

Possibly nothing is broken. Prompt cache hits inside a Claude API batch are best effort, because the requests run concurrently. In one run the later requests may read the shared prefix from cache, and in another most of them may write it again. The Claude Cookbook cost-optimization guide (August 2026) saw exactly this with ten Sonnet requests sharing one explicit breakpoint on the system prompt. The trial that read the prefix cost $0.0060 per task, while the trial that mostly rewrote it cost $0.0194 per task. Run several trials before you estimate batch cost from your own numbers.